**Q: My change this round targets one tool description that only matters for a handful of cases. To save time, could I score just those and put the number in the table?**

That number wouldn't line up with the other rows. In a hill-climbing loop, where you change a Claude-powered app and re-run a fixed eval each round, every round runs the full eval: all cases, at the rep count you chose (reps being the repeated runs of each case). Running the whole set each time is what keeps every score in the history directly comparable, so round 7 can be read against round 3 or the baseline. A narrow change still gets the complete pass.